An administrator whose organization uses Claude's HIPAA configuration sees that an owner has just switched on Skills to keep plugins running in the Claude Desktop app. A teammate concludes that anything an owner approves must now fall under the organization's BAA.

That conclusion is wrong. For organizations on the HIPAA configuration, the BAA doesn't cover connectors, plugins, or skills, and an owner turning them on does not alter that. Protected health information (PHI) has to be kept out of all three.

The point is timely for Team and Enterprise organizations, because those with Skills disabled must turn Skills on before November 30, 2026 to keep plugins in Claude Desktop. The administrator tells staff that the setting makes plugins available and that PHI still stays out of connectors, plugins, and skills.